Short-lived tokens remove a risk that comes with a long-lived key, which is that the key leaks. A service that fetches token usage and cost for a Claude Console organization from Claude Platform's beta Usage and Cost Analytics API can run on such tokens and do without an Admin API key. The mechanism that provides them is a Workload Identity Federation rule with the `org:admin` scope, an option open to Console organizations.